**`capabilities.compaction` and `capabilities.context_management`**

In the Claude API's beta Models API, `capabilities.compaction` reports support for server-side compaction, meaning the top-level `compaction` parameter, and the accepted `compaction.type` values such as `summarize`. It may be `null`. `capabilities.context_management` is a separate entry covering context management and its strategies: `clear_thinking_20251015`, `clear_tool_uses_20250919` and `compact_20260112`, each of which can be `null`.

```json
{
  "compaction": {
    "summarize": { "supported": true },
    "supported": true
  },
  "context_management": {
    "clear_thinking_20251015": { "supported": true },
    "clear_tool_uses_20250919": { "supported": true },
    "compact_20260112": { "supported": true },
    "supported": true
  }
}
```